# Design note: availability and data handling for strict tool use

**Purpose.** Our agent calls internal functions through Claude, and we plan to adopt strict tool use: `strict: true` on a tool definition, which makes Claude's tool inputs follow that tool's JSON Schema. Building agentic workflows and ensuring type-safe function calls are two of its intended uses. The other two are validating tool parameters and handling complex tools with nested properties. This note records where the feature runs and what it retains.

**Platforms.** Strict tool use is stable on the Claude API, on Amazon Bedrock including bedrock-runtime, and on Claude Platform on AWS. It has the same status on Microsoft Foundry and on Claude Models on Google Cloud, in both the Anthropic managed and Google managed variants.

**Models.** Twenty models support it. In the 5 series, these are `claude-fable-5-2`, `claude-mythos-5-2`, `claude-fable-5-1`, `claude-mythos-5-1`, `claude-fable-5`, `claude-mythos-5`, `claude-opus-5-6`, `claude-opus-5-5`, `claude-opus-5`, `claude-sonnet-5-6`, `claude-sonnet-5-5`, `claude-sonnet-5` and `claude-haiku-5-5`. The 4 series contributes `claude-opus-4-8`, `claude-opus-4-7`, `claude-opus-4-6`, `claude-sonnet-4-6`, `claude-opus-4-5-20251101` and `claude-haiku-4-5-20251001`. The list is completed by `claude-mythos-preview`.

**Retention.** Eligibility for zero data retention (ZDR) is qualified, not unconditional, and restrictions apply to the models that Anthropic classes as Covered Models. Prompts are not stored, and neither are Claude's outputs. The JSON schema is the one item cached, and it is kept for up to 24 hours counted from its last use. For our design, the cached item is the schema we write for a strict tool, not the conversation in which the tool is called.